**Can I mix cursor styles under the Managed Agents beta header?**

*My requests send `anthropic-beta: managed-agents-2026-04-01` and no `files-api-2025-04-14`. I'd like to use `before_id` together with `page` while migrating.*

You can use either style, but not both in one request. With that header combination, `GET /v1/files` still accepts `before_id` and `after_id`, though neither can be combined with `page` or `ids[]`. The list response includes `has_more`, `first_id` and `last_id` alongside `next_page`.

This allowance on the list endpoint is the only difference from the stable Files API shapes under that header. Later Managed Agents beta versions receive the plain shape, `{ data, next_page }`, where `before_id` and `after_id` return a 400 error. Move to passing `next_page` back as `page` before you change beta versions.